Feedback at Quantium reaches teams more often and more consistently, and leaders are freed from basic review cycles to hold deeper strategic conversations. This is one executive's account of how Claude fundamentally changed coaching and development at the data analytics and AI consulting firm. It appears in Anthropic's customer case study on Quantium and comes from Chief Operating Officer Ben Chan.